Starting a Zoom meeting as host from a React Native app requires passing the ZAK, the token supplied as `zoomAccessToken`. Joining a meeting follows a different recipe, built from a JWT, a `meetingNumber` and a password. These are the ZAK-based host start flow and the join pattern of the Zoom Meeting SDK for React Native, as described in `zoom-meeting-sdk-react-native`, a skill of the partner-built Zoom plugin in Anthropic's anthropics/knowledge-work-plugins repository.